**Seeing `result: "skipped"` in some `retention_sweep` events from Claude Code. Meaning?**

Claude Code paused the sweep on that machine. The `retention_sweep` OpenTelemetry event reports on the cleanup pass that enforces `cleanupPeriodDays`, the setting for how long local transcripts are retained. When its `result` attribute is `"skipped"`, read `skip_reason` in the same event, because that attribute gives the cause.

Keep this case apart from two others. Errors met while listing or deleting files are reported by an `error_count` above zero. A machine that sends no `retention_sweep` event at all is a third situation and isn't a failure on its own, for example when nobody has started Claude Code there.